**Q: With several MCP servers on one agent, how does Claude Managed Agents know which token goes to which server? Do I map them by server name?**

The mapping is by URL, not by name. A vault is Anthropic's managed store for credentials, and every MCP credential in it is tied to a single MCP server URL. Anthropic matches each credential to the server with that URL. Your part is to attach the vault through `vault_ids` in the request that creates the session:

```json
{
  "agent": "agent_abc123",
  "environment_id": "env_abc123",
  "vault_ids": ["vlt_abc123"]
}
```

Make sure that each credential's URL corresponds to the `url` declared in the agent's `mcp_servers`. Attach the vault at creation, since `vault_ids` is create-only.